**Change plan: a new model and a new platform for an existing worker fleet**

A team runs always-on `ant` CLI workers for Claude Managed Agents. Each worker is a long-running process on the team's own host that continuously polls a queue and runs the sessions it claims. Today the agent uses `claude-sonnet-4-6` on the Claude API. The team plans to adopt `claude-opus-5-5` and to deploy on Claude Platform on AWS. The table records which availability facts move with these changes.

| Item | Before | After |
| --- | --- | --- |
| Model | `claude-sonnet-4-6` | `claude-opus-5-5` |
| Platform | Claude API | Claude Platform on AWS |
| Status of prebuilt self-hosted workers | Beta | Beta |
| Required beta header | `managed-agents-2026-04-01` | `managed-agents-2026-04-01` |

**Model.** The Managed Agents API supports all models, and the prebuilt workers carry beta status on every one. Picking a newer model does not take the workers out of beta.

**Platform.** Prebuilt self-hosted workers are offered on the Claude API and on Claude Platform on AWS. Both offer them as a beta, so the target platform is a supported one with the same status.

**Header.** Because the workers remain a beta feature of Managed Agents, requests after the change still need `managed-agents-2026-04-01`.

**Old sessions.** A session is a stateful resource, and its transcript stays until someone deletes it. If the team wants the transcripts of its earlier `claude-sonnet-4-6` sessions gone, the plan needs an explicit deletion step. Managed Agents is not eligible for zero data retention (ZDR); the exception is self-hosted Managed Agents under Legacy ZDR.